Temper is, in the words of Datadog's VP of engineering Sesh Nalla, the company's attempt at a universal machine tool for agentic systems. By that he means the smallest kernel agents need in order to build what they require safely and precisely. The term comes from manufacturing, where machine tools are the jigs, fixtures, gauges and mills that produce precise, repeatable parts. Those tools made parts composable, inspectable and replaceable.